Claude Code can ask the server to review the actions taken in auto mode. Stopping those requests means setting the environment variable `CLAUDE_CODE_AUTO_MODE_SERVER` to `0`. The minimum version is v2.1.271, rising to v2.1.281 when Claude Code connects directly to the Anthropic API. The opt-out has a dated limit: starting February 16, 2027, versions v2.1.345 and later disregard the `0` value outside cloud sessions.

```json
{
  "env": {
    "CLAUDE_CODE_AUTO_MODE_SERVER": "0"
  }
}
```